**Which actions count as activity in a project**

An engineering manager keeps a Claude project for a product launch. It was created months ago, and last week a teammate added a new specification to its knowledge base. The company is on the Claude Enterprise plan and deletes data after a set time, so the manager wants to know which date governs the project.

That deletion schedule is set through custom data retention controls, the Enterprise feature with which a Primary Owner or Owner decides how long Claude stores chats and projects. For a project, the retention period starts from the time the project was last updated. Updates include creating a chat in the project and modifying the project knowledge base.

Last week's knowledge base change is therefore the starting point, unless a later update follows. When the period ends, the project, its chats and its artifacts are permanently deleted.